Debugging a streaming crash in the `anthropic` Ruby gem, an engineer finds that reading a field raises right after the code copied values from an incoming event. The event simply lacked that value, the code assigned `nil`, and the field is declared as allowing nil, so he is puzzled. CLAUDE.md in `anthropics/anthropic-sdk-ruby` covers the case among streaming assumptions that don't hold, each of which has bitten the accumulator at least once. Assigning `nil` through a generated setter poisons the field, even one declared `nil?: true`, and the next typed read raises.

The accumulator, which folds streamed delta events into the final message, should copy delta fields only when they are present. He guards each assignment so that an absent value skips the setter entirely, which leaves the field unpoisoned for the next read.